Writing next year's maintenance plan, the sole developer of a greenhouse-monitoring service reviews how its old server encrypts calls to the Claude API. A compatibility request to `https://code.claude.com/docs` from that server already failed during the handshake with `wrong curve`, and she wants one change that will last.

Enabling TLS 1.3 is that change. The certificates for `api.anthropic.com`, `platform.claude.com`, and `claude.ai` are switching to P-384 keys, and TLS 1.3 is the recommended fix for a client that can't complete a P-384 handshake. The Claude API will also require TLS 1.3 in the future, so the work is needed eventually.

If the server can't take TLS 1.3 yet, the alternative is to enable the P-384 curve, named `secp384r1`. That addresses the handshake failure but leaves the coming requirement unmet. With either fix, she keeps the existing TLS versions and curves enabled.